A 400 from the Claude API after moving Java code to Opus 4.7 or later, Sonnet 5 or later, or Fable / Mythos 5/5.1/5.2 can come from a leftover thinking budget. Those models no longer accept a fixed token count for thinking. Opus 4.6 and Sonnet 4.6 mark the same setting as deprecated rather than removed. The call to look for in Claude Java SDK code is the `ThinkingConfigEnabled` budget, and the fix is to switch to adaptive thinking, which lets Claude set the amount dynamically.

```java
// Rejected with a 400 on the models that removed budgets
.thinking(ThinkingConfigEnabled.builder().budgetTokens(N).build())

// Use instead
.thinking(ThinkingConfigAdaptive.builder().build())
```